The list cost of a Claude Managed Agents session has two components: tokens, priced with prompt caching, and session runtime. Within the token part, the cache duration affects the price of cache writes. A write made with the 1-hour cache duration costs more than a 5-minute cache write. Anthropic used this platform list cost as the basis for pricing its internal defect-search benchmark.